`client.beta.deployments.unpause()` is the Python SDK call that restarts a paused scheduled deployment in Claude Managed Agents (beta). A scheduled deployment runs an agent on a cron schedule, and a paused one carries a `paused_reason`. Unpausing clears that field and resumes the schedule from the next scheduled occurrence. Triggers that fell inside the paused period are not backfilled.

```python
client.beta.deployments.unpause(deployment.id)
```